# Procedure: narrowing down why comments will not load

Follow these steps when **Attest** cannot be clicked on the Security posture page in claude.ai and a comment-loading message is on screen. An attestation is the value that a member saves on a control, and a comment can be stored with it.

**1. Confirm which message you have.** This procedure is for "This attestation may have a comment that couldn't be loaded." It is visible on the attestation and inside the dialog box. A similar message, "This control's attestation has a comment that this page no longer shows for your organization," is a separate case with a different first step: contacting the Anthropic account team. On-screen wording or language can vary, and saves can also be refused for other causes with other messages.

**2. Reload and try again.** Do not clear the attestation.

**3. If the message stays, contact your Anthropic account team.** Clearing is still the wrong move, since it deletes any comment for good.

**4. Compare with another member who can attest.** Ask whether the message appears for that person too.

| Cause | Who gets the message | Effect of a reload |
| --- | --- | --- |
| The page could not load the comments for you | You; another member might load the page without it | Can end it |
| The page cannot load one stored comment | Every member | Might not end it |

The second cause spreads to everyone because the page fetches all of the organization's comments together. The page does not identify the comment that fails, so inspecting attestations one at a time will not locate it.